**Q: Fable, Mythos, Haiku. Which versions accept effort on the Claude API?**

Effort, the parameter that controls how many tokens Claude spends on a response, is available on these models through both the Messages API and Managed Agents on the Claude API. For Fable, the supported versions are Claude Fable 5.2, Claude Fable 5.1 and Claude Fable 5. For Mythos, they are Claude Mythos 5.2, Claude Mythos 5.1, Claude Mythos 5 and Claude Mythos Preview. Haiku has a single entry: Claude Haiku 5.5 (`claude-haiku-5-5`) is the only Haiku model listed as supporting effort there. Cloud platforms such as Amazon Bedrock and Claude Platform on AWS have their own lists, which don't always match.